**Worked Example: One Team Prepares a Repo and Sorts Its Changes**

The team here is hypothetical. Its actions apply the advice in Anthropic's article "The path to an AI-native SDLC: where and how to start" (December 17, 2026), which concerns the software development lifecycle (SDLC).

The tech lead begins by choosing between two repos. One has a corrected and merged repo map and a short, shared CLAUDE.md, and the other has neither. She picks the first, because the article recommends starting where Claude can act with full context. She confirms that every session in that repo can be tracked, so the team can later produce evals (test cases defining correct results) to iterate downstream. She also connects Claude to the internal tools and third-party plugins the team uses.

Next she makes tests and the build run with one command, which lets Claude check its own work. A code check that engineers keep repeating by hand becomes a verification skill. The team designs an MCP server through which Claude queries one internal system, giving Claude knowledge of the stack, company and domain.

An engineer then exports Claude Code session telemetry to the monitoring system the organization already watches. Usage, cost and tool failures become visible for each team. The article's authors say such data helps identify bottlenecks, build the business case and quickly catch technical issues.

Once all the article's prerequisites are met, the team sets risk levels. A senior engineer and the control owner sort recent changes into exploration, routine and critical lists, recording a rationale. Following what the article calls the ideal basis, they review industry regulations and the scope of impact, and they consult data on past incidents, issues, reverts and fix-forwards.